# Troubleshooting the `ant` CLI: installation and sign-in

`ant` is the command-line tool for the Claude API. These entries cover problems between installing it and using its sign-in.

**The shell can't find `ant` after `go install`.** Building from source uses this command and needs Go 1.26.11 or later:

```bash
go install github.com/anthropics/anthropic-cli/v2/cmd/ant@latest
```

Go writes the binary to `$(go env GOPATH)/bin`. When that directory is missing from `PATH`, add it:

```bash
export PATH="$PATH:$(go env GOPATH)/bin"
```

**Code on Windows doesn't find the sign-in.** On Windows, `ant` can be installed inside Windows Subsystem for Linux (WSL) with the curl install command. If you ran the login inside WSL, run your program inside WSL as well so that it locates the sign-in.

**The browser asks for an organization and a workspace.** This is expected. `ant auth login` opens the browser, and the first sign-in has you choose an organization (only if you belong to several) followed by a workspace.

**The SDK ignores a successful login.** Check whether `ANTHROPIC_API_KEY` is set. The Anthropic SDK and the CLI use the credentials from `ant auth login` automatically, except when that environment variable is present.

**An API key that worked earlier is gone.** A key set with `export ANTHROPIC_API_KEY="sk-ant-..."` belongs to the shell session in which you typed it. A new terminal needs the export again before the SDK or CLI can read the key from it.